**Practice problems: Claude API tool settings**

Background: by default the Claude API buffers and validates each tool-input parameter before streaming it. Setting `eager_input_streaming: true` on a tool turns that buffering off.

**Problem 1.** A nightly job sends non-streaming requests with a custom `send_email` tool. Should the tool set `eager_input_streaming`?
*Answer.* No. The field is ignored there and should not be set. It applies to streamed requests: those made with `client.messages.stream(...)`, with `stream=True`, or through the tool runner (beta) with streaming on.

**Problem 2.** A streamed request lists `code_execution`, `mcp_toolset` and a custom `search_database` tool. Which can take the flag?
*Answer.* Only `search_database`. The other two are server tools, as is `web_search`, and the field is not valid on server tools.

**Problem 3.** One tool receives `{"location": "Paris"}` and another receives a whole source file. Under default buffering, which one makes users wait?
*Answer.* The second. Buffering is invisible for a tiny argument, but a file body, code block or document must be generated in full before anything arrives.

**Problem 4.** On Claude Sonnet 5.6, a tool sets `eager_input_streaming: true` and `strict: true`, and its input lands all at once at the end. Is that a bug?
*Answer.* It is expected. On Claude Sonnet 5.6 and Claude Opus 5.6, such a tool is still checked, and its input can arrive that way.

**Problem 5.** A PHP developer uses `BetaRunnableTool` and expects a schema to be generated. What is wrong?
*Answer.* That class wraps a run closure around a hand-written JSON schema, the same raw format used in the manual approach and in SDKs that lack tool runner support.